**Q: For logging I just need a message's role as text. How do I get that from a `MessageParam` in the Claude Go SDK v2?**

Call `message.GetRole()`. It returns a pointer to a `string`, and the pointer is `nil` when none of the union's fields is set, so check it before dereferencing.

The `MessageParamRole` and `BetaMessageParamRole` types and their constants were removed in v2. `MessageParam` is a union with three fields: `OfUser` (`*UserMessageParam`), `OfAssistant` (`*AssistantMessageParam`) and `OfSystem` (`*SystemMessageParam`). To branch on the role, test which one is set:

```go
// Before
if message.Role == anthropic.MessageParamRoleUser {
	blocks = message.Content
}

// After
if message.OfUser != nil {
	blocks = message.OfUser.Content
}
```